Two coworkers at a logistics firm were browsing hooks and skills in anthropics/claude-code-playground, the GitHub repository where Anthropic's DevRel team shares Claude Code setups, skills and demos. One of them reads English slowly and hoped to see the community's behavior rules in another language. The other had a few general questions about those rules.

Both needs are covered at the end of the repository's CODE_OF_CONDUCT.md, which is adapted from the Contributor Covenant, version 2.1. For answers to common questions about the code of conduct, the file sends readers to the FAQ at https://www.contributor-covenant.org/faq. For other languages, it states that translations are available at https://www.contributor-covenant.org/translations. Both addresses are on the Contributor Covenant's own website, so the first coworker opened the translations page and the second opened the FAQ.